A sports-news site writes match recaps with Claude through Google's own hosted offering and wants to switch to the one Anthropic operates. The developer swapped a class name, hit errors, and realized the work has an order.

Going from Claude Models on Google Cloud (Google managed) to Claude Models on Google Cloud (Anthropic managed) takes six steps:

1. Finish the whole account setup for the Anthropic managed offering.
2. Give the IAM role `roles/claude.user` to every identity that will call it, and put the project and workspace ID in environment variables.
3. Install the SDK package containing the new client.
4. Change the import and client creation, for example `AnthropicVertex` to `AnthropicGoogleCloud` in Python.
5. Review model IDs and the features in use.
6. Send a test request to confirm the setup, then run the site's own code.

Rate limits deserve a check before production traffic moves.